**Can I go back to 200K context? Claude Code on Microsoft Foundry with Sonnet 5 gives me 1M and I don't want it.**

Yes. Set `CLAUDE_CODE_DISABLE_1M_CONTEXT=1` and Claude Code keeps a 200K context window instead of the 1M one.

Bash or Zsh:

```bash
export CLAUDE_CODE_DISABLE_1M_CONTEXT=1
```

PowerShell:

```powershell
$env:CLAUDE_CODE_DISABLE_1M_CONTEXT = "1"
```

You are seeing 1M because Sonnet 5 and later is among the models that run with the 1M token context window by default on Microsoft Foundry. The others in that group are the Fable models, Haiku 5.5, and Opus 4.7 and later. Leaving off the `[1m]` suffix doesn't hold these models at 200K, so the variable is the way to do it.